Sensitive span attributes stopped being emitted without an opt-in as of Claude Code 2.1.101. The release achieved this by having its tracing respect `OTEL_LOG_USER_PROMPTS`, `OTEL_LOG_TOOL_DETAILS` and `OTEL_LOG_TOOL_CONTENT`. The feature that began honoring these three variables is the one the Claude Code changelog calls beta tracing.